**What five records and a matching row count actually prove**

Checking five records establishes that those five are right and leaves the other mappings unverified. An export whose row count agrees with its own manifest is internally consistent, yet the query behind it may still have missed rows. Because of such limits, Claude reports `validated for <scope>` plus the open items and never an unqualified "verified". It logs admin-confirmed fields, the number of records sampled and compared, the transforms checked, and completeness against an independent count from the connected system, each on its own. This is how `custom-connector`, in Anthropic's Claude for Manufacturing plugin, defines validation.